**Annotated listing: a board-game rules assistant in C# on the Claude API**

A game publisher wants Claude to answer questions about a rulebook. This request, written with Anthropic's official C# SDK, carries long standing instructions, the rulebook PDF and a question.

```csharp
var response = await client.Messages.Create(new MessageCreateParams {
    Model = "claude-opus-5-6",
    MaxTokens = 16000,
    System = new List<TextBlockParam> {                          // (1)
        new() {
            Text = longSystemPrompt,
            CacheControl = new CacheControlEphemeral(),
        },
    },
    OutputConfig = new OutputConfig { Effort = Effort.High },    // (2)
    Thinking = new ThinkingConfigAdaptive(),                     // (3)
    Messages = [
        new UserMessageParam {
            Content = new List<ContentBlockParam> {              // (4)
                new DocumentBlockParam { Source = new Base64PdfSource { Data = base64String } },
                new TextBlockParam { Text = "Can two players share a tile?" },
            },
        },
    ],
});
var written = response.Usage.CacheCreationInputTokens;           // (5)
var read = response.Usage.CacheReadInputTokens;
```

1. The long system prompt is a `TextBlockParam` in a list, and its `CacheControl` marks it for prompt caching.
2. Effort belongs inside `OutputConfig`; `MessageCreateParams` has no top-level effort property. The bare enum member is enough, because `ApiEnum<string, Effort>` converts implicitly from `Effort`.
3. Adaptive thinking sits beside the effort level. Setting the pair on one request is how a C# caller trades cost against quality.
4. The PDF travels base64-encoded in a document block, with the question as a text block in the same user message. Only `Data` is assigned: `Base64PdfSource` supplies `MediaType = "application/pdf"` and `Type = "base64"` on its own.
5. These two `Usage` values show whether caching took effect. The publisher reads them after each call to verify cache hits instead of assuming that the marker in (1) worked.